"I can't get in" and "the API returned an error" sound like similar complaints, but on Claude Models on Google Cloud (Anthropic managed) they have different owners. The second complaint concerns Claude itself, which Anthropic runs in this offering, so an API error goes to Anthropic Support. The first concerns access, which Google Cloud handles along with billing for the project through which you reach the Claude API. An access problem therefore goes to Google Cloud Support.